A missing expiry field in a Claude Files API response points to the old beta header: requests that include `files-api-2025-04-14` get the field back only for files that have an expiry. Without the header, using `client.files` in the TypeScript SDK (0.119.0 or later), a non-expiring file reports `null`. A strict comparison like the one below is therefore suited to header-free calls, and the field it tests is `expires_at`.

```typescript
const uploaded = await client.files.upload({
  file: await toFile(fs.createReadStream("report.pdf"), undefined, {
    type: "application/pdf",
  }),
});
if (uploaded.expires_at === null) console.log("No expiry");
```